Before handing git a credential from a hook script, decide whether you would accept a Claude Code session holding that credential, because a session can obtain it. A session is able to name a credential helper or filter driver in git config, and the hook's git command can then run it. This exposure applies to lifecycle hooks on self-hosted runners, and it's one of the things to plan for when deploying the self-hosted Agent Proxy, which is in public beta.